`metrics` on a `Variant` cannot override a per-example score in a hillclimb eval report. The field, optional in the hillclimb/v2 `state.json`, maps metric ids to numbers for one compared version:

```ts
metrics?: { [metric_id]: number }
```

If a metric also appears in `examples[].results`, the UI derives it from those rows and ignores the number in this map. The map therefore serves summary-only metrics and nothing else.